# Code review: cleaning up pre-started processes in the TypeScript Agent SDK

The change under review uses two handle types from `@anthropic-ai/claude-agent-sdk`. `WarmQuery` comes from `startup()` and wraps a subprocess that is already spawned and initialized. `SpareProcess` (alpha, TypeScript Agent SDK v0.3.282 or later) comes from `prewarm()` and isn't yet bound to a session.

```typescript
async function answerAll(warm: WarmQuery, prompts: string[]) {
  if (prompts.length === 0) return;
  for (const prompt of prompts) {
    for await (const message of warm.query(prompt)) console.log(message);
  }
}

const pool: SpareProcess[] = [];
function add(spare: SpareProcess) {
  pool.push(spare);
}
```

**Comment 1: the loop reuses the handle.** `query()` may be called only once on a `WarmQuery`. That one call sends a `string` or an `AsyncIterable<SDKUserMessage>` to the ready process with no startup latency and returns a `Query`.

**Comment 2: the early return abandons the subprocess.** Call `close()` to discard an unneeded warm query without sending a prompt. Because `WarmQuery` implements `AsyncDisposable`, `await using` also works:

```typescript
async function answer(handle: WarmQuery, prompt?: string) {
  await using warm = handle;
  if (prompt === undefined) return;
  for await (const message of warm.query(prompt)) console.log(message);
}
```

**Comment 3: the pool never notices a dead spare.** The `exited` promise settles when the process exits, whether or not it was claimed. Watch it, drop the spare from the pool, and replace any spare that exits before a claim.

**Comment 4: plan for shutdown.** `close()` on a `SpareProcess` terminates the process. On an unclaimed spare it discards the spare and rejects the `claimed` promise, so code that awaits `claimed` should handle that rejection.